The authentication history page in the Claude Console, at `platform.claude.com/keys/workload-identity?tab=history`, helps diagnose replayed identity tokens in Workload Identity Federation, the feature that exchanges identity provider JWTs for short-lived Claude API access tokens. JWTs with a `jti` claim are single-use by default. When a workload presents one that has been exchanged before, the exchange is rejected and the page shows the reason `jti_reused` for it.